Priya maintains the backend for a small logistics company that already runs jobs on Modal. She wants her Claude agent's sessions to execute there, each in its own isolated space, and she wants a working example to read before she builds anything.

The Modal demo in the anthropics/claude-quickstarts repository, at `managed-agents/self-hosted-sandboxes/modal/`, does this. It runs managed-agent sessions in Modal Sandboxes, one Sandbox per session, and a webhook from Anthropic starts them. The demo consists of two files. `modal_sandbox_webhook.py` is a Modal app that receives the webhook and starts Sandboxes. `sandbox_runner.py` is the code that runs inside each Sandbox and services that session's work. Sessions reach Modal through a self-hosted environment, which acts as a work queue rather than a sandbox template.